**Image inputs, PDFs and URL source blocks in the Anthropic TypeScript SDK**

Image inputs for messages were added to the Anthropic TypeScript SDK (anthropic-sdk-typescript) in version 0.15.0 on 2024-03-04. PDF support followed in version 0.31.0 on 2024-11-01, a release that also added message token counting. URL source blocks, which give a URL as the source of an image or a PDF, arrived in version 0.38.0 on 2025-02-27.